# Dynamic workflows in Claude Code: moving the plan into code

A dynamic workflow is a Claude Code feature for running many subagents at once. A subagent is a worker that Claude spawns, and the workflow is a JavaScript script that orchestrates those workers. You describe the task, Claude writes the script for it, and a runtime executes the script in the background. Your session stays responsive while the agents work. The feature is available on all paid plans (on Pro it must first be turned on in `/config`), with Anthropic API access, and on Amazon Bedrock, Google Cloud's Agent Platform, and Microsoft Foundry.

Two situations call for a workflow. In the first, the task needs more agents than a single conversation can coordinate. In the second, you want the orchestration written down as a script that you can read and run again.

The script owns the loop, the branching, and the intermediate results, which it keeps in script variables. Claude's context therefore holds only the final answer. Other Claude Code mechanisms store partial work elsewhere. Subagents and skills (instructions that Claude follows) put intermediate results in Claude's context window. Agent teams, in which a lead agent supervises peer sessions, keep them in a shared task list.

A plan held in code does more than raise the agent count, because the script can apply a repeatable quality pattern. One pattern has independent agents adversarially review each other's findings before anything is reported. Another drafts a plan from several angles and weighs the drafts against each other. Both produce a more trustworthy result than a single pass.